To get a tunnel-only certificate authority (CA) with a path length of 0 and critical key usages `keyCertSign` and `cRLSign`, as the "Your own CA" option of a Claude Enterprise MCP tunnel calls for, start in a directory that is new and empty. The key is an EC key on `secp384r1`, the digest is SHA-384, and the validity is 1825 days.

```bash
(umask 077; openssl req -x509 -newkey ec -pkeyopt ec_paramgen_curve:secp384r1 \
  -pkeyopt ec_param_enc:named_curve -nodes -sha384 -days 1825 -keyout ca.key -out ca.crt \
  -config <(printf '%s\n' '[req]' prompt=no distinguished_name=dn x509_extensions=ca \
    '[dn]' 'CN=MCP Tunnel CA' '[ca]' basicConstraints=critical,CA:TRUE,pathlen:0 \
    keyUsage=critical,keyCertSign,cRLSign subjectKeyIdentifier=hash))
```

This `openssl req -x509` call leaves `ca.crt` and `ca.key` in that directory.